Finding a customer's bucket and looking over the files for its setup are both open to a platform that provides Anthropic's Enterprise Frontier Safeguards (EFS) to other companies. Such a bucket may be held by the platform or by the customer, and it undergoes a daily check. If that check fails, Anthropic usually emails the platform's organization rather than the customer. The means of finding buckets is the bucket lookup, and the files open to review are the setup files.